Marta runs a small shop that sells ceramic planters and pays for ads on Facebook and Instagram. She wants help in Claude with checking how those ads perform, confirming that her tracking works and writing new ad text, but she does not want a tool to edit her live campaigns.

The Claude marketplace lists a plugin for this, called Facebook Ads Optimizer - Automations.app. According to its listing, the plugin audits Facebook and Instagram ads, checks Meta Pixel and Conversions API (Meta's tools for reporting conversion events), drafts creative, and plans Meta Ads improvements that are read-only. It includes 10 skills, and all of them are described as instruction-only.

Marta can find it at https://claude.com/marketplace/plugins/facebook-ads-optimizer-automations-app, where an "Add to Claude" button appears above the list of included skills.